Clear Street MCP, the plugin listed as Clear Street in the Claude marketplace, connects a user to their own Clear Street account information. According to the listing, that information includes balances, positions, orders, trades and portfolio history. The listing adds that the plugin also provides real time market data and finance news alongside the account details.